`AllocateNumber` and `AddBYOCPhoneNumber` are two operation IDs under the Phone Numbers tag of the Zoom Number Management API, as listed in the Zoom plugin for Claude. The first is a PATCH request that allocates or unallocates phone numbers. The second is a POST request that adds BYOC phone numbers. Each has its own path:

```
PATCH /number_management/allocation    AllocateNumber
POST  /number_management/byoc_numbers  AddBYOCPhoneNumber
```